Priya, a freelance grant writer, was invited by a nonprofit to a proposal draft made with Claude Docs. She wants Claude's help on it but has two questions first: how much can Claude do there, and where does the conversation end up?

When an invited person clicks "Start chat" at the top of a Claude Docs doc or a Claude Sheets sheet, Claude can do some of what that person's access allows. Priya's access level, which the inviter chose, is therefore the ceiling, and Claude may not be able to do everything she can do herself. What Claude reads from the doc becomes part of a chat in Priya's own account. The same rules hold for a sheet, except that the button isn't in Claude Mobile, so a sheet needs a browser.